**Instructions that never get picked up**

Grace, a financial analyst, wrote custom instructions for pulling tables out of reports, but Claude does not reach for them when she asks. Such instructions are called a skill, and the skill's description determines when it activates. Hers says only "document processing skill."

Anthropic's November 19, 2025 article "How to create Skills: Key steps, limitations, and examples" advises building descriptions around capabilities and scenarios, not generic keywords. A description that triggers should include action verbs, specific file types and clear use cases.

The article's replacement for that vague phrase reads:

```
extract tables from PDFs and convert to CSV format for data analysis workflows
```

This version has verbs (extract, convert), file types (PDFs, CSV) and a use case (data analysis workflows), so all three recommended elements are present.